The Claude Code warning `No commands found in plugin <name> custom directory`, raised when a plugin's `commands` path has no command files, has a single destination: the `claude --debug` log. That log is stored at `~/.claude/debug/<session-id>.txt`, and the line is recorded there when the plugin loads. The session itself prints nothing about it, and the **Errors** tab doesn't list it either, so reading the debug file is how a plugin author finds it.